**Q: The computer double-click input in the Claude Messages API has a `text` field. I assumed that's for text to type after the click?**

It isn't for typing. In `ComputerDoubleClickInput`, `text` names a key combination to hold down during the double-click, such as `"ctrl"`, `"shift"` or `"ctrl+shift"`. The field is an optional string and may also be null. It sits alongside the optional `coordinate`, the (x, y) pixel position to click:

```json
{"coordinate": [200, 150], "text": "ctrl+shift"}
```

That input double-clicks the left mouse button at (200, 150) while ctrl and shift are held down.